A user who asked Claude to spawn teammates and can't see them should look below the prompt input if the team is running in in-process mode. There, moving with the up and down arrow keys picks out one of the spawned Claude Code instances, and Enter shows it. That area is the agent panel, used by Claude Code agent teams, an experimental feature enabled with `CLAUDE_CODE_EXPERIMENTAL_AGENT_TEAMS=1`.